Reading CI status for auto-fix on GitHub Enterprise Server uses the Actions permission of Claude Code's GitHub App, while CI providers that report commit statuses rather than check runs are read through Commit statuses. Seeing a merge queue's commits and receiving `merge_group` events needs Merge queues. GitHub demands Metadata of every app. To match the Claude GitHub App on github.com, which checks a connecting user's organization role when linking an installation, the app includes Organization members. The manifest, on Team and Enterprise plans, grants these five read access.